Claude Platform on AWS and Claude Models on Google Cloud (Anthropic managed) both follow the same data retention policy as the first-party Claude API. On each of them, zero data retention (ZDR) in its Legacy ZDR form is available on request. Under that arrangement Anthropic does not store prompts or responses at rest once the API response is returned, except where needed to comply with law or combat misuse. The person to ask on either platform is your Anthropic account representative.